**Using a gcloud token to read a telemetry destination's workspaces**

The access token from `gcloud auth application-default print-access-token` authenticates a request for a telemetry destination's workspace list on Google Cloud (Anthropic managed). Set `$ANTHROPIC_GOOGLE_CLOUD_PROJECT` to the project and `$DESTINATION_ID` to the destination's `tdst_...` ID, then run:

```bash
curl https://claude.googleapis.com/v1/projects/$ANTHROPIC_GOOGLE_CLOUD_PROJECT/locations/global/claudeOrganization/invoke/v1/organizations/telemetry_destinations/$DESTINATION_ID/workspaces \
    -H 'anthropic-version: 2026-10-21' \
    -H "Authorization: Bearer $(gcloud auth application-default print-access-token)"
```

This command is the Google Cloud version of the Claude API's beta List Telemetry Destination Workspaces endpoint.